**We only re-fetch a remote session from the Compliance API when its `updated_at` changes. Could that miss anything?**

Yes. For some products, the remote session messages endpoint returns a session as the messages of the user's chat, and such a session can gain messages while `updated_at` stays the same. Read those sessions again periodically instead of waiting on that field.

These sessions differ in other ways too. Message text that the product didn't show the user is left out, which the `truncated` and `content_unavailable` fields help you spot. An entry may stand for input from outside the chat, such as a task or a reaction. For a voice call, you get only what was saved to the chat.